**Expected disruption when end-customer attribution begins**

Lost thinking blocks and `404` errors on message threads can appear in an end customer's open Claude API conversations just after you begin attributing their requests. They are no reason to hold back the attribution. Those conversations started without a user profile ID, and any move between no ID and the ID of a profile with `access_type` set to `passthrough` has these consequences. Go ahead and send the customer's `passthrough` ID in the `anthropic-user-profile-id` header, including on conversations that are already underway.